**Detecting a call that the API hasn't run yet**

An application that uses async tools on the Claude Messages API, where slow custom calls get their results later, has to notice server-side calls that are still pending. To check, take the `id` of each server tool or MCP connector call in a response and look for a later block in that response with a matching `tool_use_id`. Without a match, the `server_tool_use` or `mcp_tool_use` call is unfinished, and your next request is what causes the API to run it. Read `stop_reason` to choose that request's contents.